# Mantle and Claude Platform on AWS compared as Claude apps gateway upstreams

Both providers run on AWS and both derive an endpoint from `region`, yet they differ in required fields and authorization.

| | `mantle` | `anthropicAws` |
| - | - | - |
| Destination | Amazon Bedrock's Mantle endpoint | Claude Platform on AWS |
| Minimum Claude Code version | v2.1.283 on every replica | v2.1.198 |
| Required fields | `region`, `models` | `region`, `workspace_id` |
| Derived endpoint | `https://bedrock-mantle.<region>.api.aws/anthropic` | `https://aws-external-anthropic.<region>.api.aws` |

**Endpoints.** Either upstream accepts an optional `base_url` in place of the derived address. On `mantle`, the override must still finish with `/anthropic`. On `anthropicAws`, the `region` value is limited to lowercase letters, digits and hyphens.

**Workspace header.** Claude Platform on AWS requires a workspace ID, so the gateway attaches `workspace_id` as a header to each request on an `anthropicAws` upstream.

**Authentication.** A `mantle` upstream's `auth` block has the same keys as an Amazon Bedrock upstream's. An `anthropicAws` upstream authenticates with either SigV4 signing or an API key in `auth.api_key`, which goes out as `x-api-key` and isn't a bearer token. If both are set, the API key takes precedence. Writing `auth: {}` selects the AWS SDK's default credential chain, the one the Bedrock upstream uses.

**Authorization.** For Mantle, grant its IAM actions to the role in `assume_role` when that block is set (v2.1.318 or later), and to the upstream's AWS identity when it isn't. For Claude Platform on AWS, a Bedrock-scoped IAM role gives no access. The platform is operated in a different AWS account from Amazon Bedrock, and SigV4 signatures for it use the service name `aws-external-anthropic`.